Streaming applications that use tools need their own retry path for one kind of refusal, even with automatic retries on another model switched on. In that path, the code resends the request and redeems the fallback credit. The case arises when the refusal lands while a tool call is streaming, that is, while a tool-use block is still open. The Claude API's server-side fallback beta leaves such a refusal unretried.